**Package versions for an existing v1 TypeScript MCP server**

An MCP server that stays on v1 of the TypeScript SDK needs the SDK itself, an HTTP client and a validation library. The suggested ranges are `@modelcontextprotocol/sdk` ^1.6.1, `axios` ^1.7.9 and `zod` ^3.23.8 under `dependencies`. Development tooling goes under `devDependencies`: `typescript` ^5.7.2, `tsx` ^4.19.2 and `@types/node` ^22.10.0. This set of six packages is the one given by the package.json template in the Node/TypeScript MCP Server Implementation Guide of Anthropic's mcp-builder skill (anthropics/skills), which is written only for projects already on v1.